**Q: Our IT group told us they'd distributed some Claude plugins through a marketplace. Is that a separate list I need to track down, or are they mixed in with the normal plugins?**

There's no separate list to find. In Claude, go to Customize > Plugins and open the Discover tab. It shows the available plugins, including any that your organization has distributed through a marketplace. To install one, select the plugin and click "Add."

Plugins that an individual colleague has shared with you directly are the exception. They don't appear in the directory and are listed under "Shared with you" in Customize > Plugins.